**How to build a fallback for creating async sessions in Claude Managed Agents (Python)**

Goal: request async tools, which let the agent work on while tool calls run, and still get a usable session when they're unavailable.

**Step 1. Upgrade first.** Older Claude SDK releases and older `ant` CLI releases have no `async_tools` field, so install the latest version. If `EnvironmentWorker` or the session tool runner serves your tool calls, update that before using async tools.

**Step 2. Ask for the feature in the create call.** Creation is the only moment a session can receive it, because session updates cannot toggle it.

```python
session = client.beta.sessions.create(
    agent=AGENT_ID,
    environment_id=ENVIRONMENT_ID,
    async_tools={"type": "enabled"},
)
```

**Step 3. Recognize the refusal.** Look for a 400 with `error.details.error_code` equal to `"async_tools_unsupported"`. The code points to one of three situations: a model doesn't support async tools, they aren't offered to you as the caller, or they aren't offered for this session's configuration.

**Step 4. Retry without the field.**

```python
session = client.beta.sessions.create(
    agent=AGENT_ID,
    environment_id=ENVIRONMENT_ID,
)
```

Tell the user that this session runs without async tools. It will stay that way for its whole life.

**Step 5. Investigate the models.** Start with the model the agent ends up with once overrides are applied, as that is the one the API tests. Next go through every predefined agent the main agent lists, including ones this session would never have started, since each of their models is tested as well. The advisor's model is not part of the check and can be ruled out.